Scholar Sidekick, an MCP plugin in the Claude marketplace, resolves eight types of scholarly identifier into structured bibliographic metadata. A scholarly identifier is a code or address that points to a published work or publication. The supported types are DOI, PMID, PMCID, ISBN, arXiv, ISSN, NASA ADS bibcodes and WHO IRIS URLs. Resolution is done by the plugin's `resolveIdentifier` tool.